**Q: I want to show session cost and plan limits in a dashboard. Is there a method for that in the Claude Agent SDK for TypeScript, and is it safe to build on?**

A method exists, but it is experimental. Version 0.3.169 of the Claude Agent SDK for TypeScript added this method on `Query`:

```ts
// q is the session's Query object
q.usage_EXPERIMENTAL_MAY_CHANGE_DO_NOT_RELY_ON_THIS_API_YET();
```

It returns structured data of three kinds: session cost, plan rate limits and local usage behaviors. The long name is the warning. The API may change and should not be relied on yet, so it suits exploration or a prototype better than a dashboard that must keep working across SDK upgrades.